The head of litigation at a regional retailer doubts that a short interview can capture how his team actually weighs disputes. The cold-start-interview skill of Anthropic's litigation-legal plugin does not expect it to. After writing the practice profile, the file that records a user's setup answers, Claude is told to close with a note titled "Your practice profile learns." The note says the profile improves as the plugins are used: when a skill's output feels off, that is usually a position to tune, and the output will say which one. It also makes this claim: "Ten minutes of setup gets you a working profile. A month of use gets you one that reads like you wrote it yourself."